A translation marketplace accepts in-progress chats from freelancers who started them under their own Claude accounts, then continues each one on whichever model fits the job. Its engineer hopes that sending small jobs to Claude Haiku 5.5 avoids any account-related loss of earlier reasoning.

It doesn't. The API can drop a thinking block, Claude's reasoning returned from an earlier turn, if another account produced it and that account is no longer in good standing. Requests to these models are subject to the rule:

- Claude Haiku 5.5
- Claude Sonnet 5.5 and Claude Sonnet 5.6
- Claude Opus 5, Claude Opus 5.5, and Claude Opus 5.6
- Claude Fable and Claude Mythos models

No error signals the drop: the request goes through, and the model replies without that block's reasoning. The response's `input_transformations` lists the blocks the API dropped or let through.